A founder's part-time finance lead sees that the forecast shows gross profit at 85% of sales and wonders whether to trust it.

The margin reasonability flags in the 3-statement-model skill of Anthropic's anthropics/financial-services repository treat that result as a WARNING. Gross Margin above 80% calls for verifying revenue and COGS (cost of goods sold). At the other end, Gross Margin below 0% is an ERROR, with the instruction to review COGS.

EBITDA Margin has its own pair of tests. Below 0% it raises a FLAG for operating losses, and above 50% it raises a WARNING that the figure is unusually high.

The finance lead goes back to verify the revenue and COGS lines behind the 85%, then compares EBITDA Margin with the 0% and 50% limits.